**Q: I'd love to run a fan page for my favorite band as a Claude profile. I'll write "fan account" in the bio and use the band's name as my username. Good enough?**

That plan misses two rules. A parody or fan Claude profile has to say so in both its name and its bio, so the bio alone isn't sufficient. The username, your unique public @name on Claude, also can't be just the name of the person or brand.

Pick carefully, since you can't change a username after you choose it. If you can't get a fan or parody name you think you should have, contact support, who will review the request without promising any username. Profiles and usernames are in beta on Ultra plans.